**`block.type == "text"` as a filter in the Python SDK**

`block.type == "text"` identifies text blocks in the `content` array of a Claude Messages API response. Wrapped in `next`, it returns the first such block's text from the `message` object that `messages.create` returns:

```python
print(next(block.text for block in message.content if block.type == "text"))
```

The filter is useful because the `text` block has no fixed position. It can follow a `thinking` block, so the first item in `content` isn't always the written answer.